**Lint rules for outgoing Claude Managed Agents events**

These rules run before a client sends events to Claude Managed Agents (beta header `managed-agents-2026-04-01`). They cover two event types: `user.define_outcome`, which sets a task and its grading rubric, and `system.message`, which appends system-level context.

**Rules O1 to O3, outcomes.** A rubric must be present. It must be either inline text, `{type: "text", content}`, or a file reference, `{type: "file", file_id}`. The iteration count is optional, falls back to 3, and may not exceed 20. In Python:

```python
def lint_outcome(event: dict) -> list[str]:
    problems = []
    rubric = event.get("rubric")
    if rubric is None:
        problems.append("O1: rubric is required")
    else:
        needed = {"text": "content", "file": "file_id"}.get(rubric.get("type"))
        if needed is None or needed not in rubric:
            problems.append("O2: use {type: text, content} or {type: file, file_id}")
    if event.get("max_iterations", 3) > 20:
        problems.append("O3: max_iterations is capped at 20")
    return problems
```

**Rule S1, model support.** Permit `system.message` only when the agent's primary model supports it:

| Family | Supported versions |
|---|---|
| Claude Opus | 4.8 and later |
| Claude Sonnet | 5.5 and later (Claude Sonnet 5 is not supported) |
| Claude Haiku | 5.5 |
| Claude Fable | 5, 5.1, 5.2 |
| Claude Mythos | 5, 5.1, 5.2 |

The rule reads the primary model alone because the platform's own check considers no other model.

**Rule S2, lifetime.** Warn when the text of a `system.message` reads like a one-off request. The appended context covers the current turn and every later one, so a remark meant for a single reply belongs in a `user.message`.

**Rule S3, placement.** Reject `system.message` inside `initial_events` at session creation, where only `user.message` and `user.define_outcome` are accepted.